**How the Claude apps gateway reports a cloud upstream's `400` or `413`**

From gateway v2.1.233, the shape of the error decides what a developer reads. Claude Platform on AWS, Agent Platform, and Microsoft Foundry wrap model API rejections in Anthropic's standard error envelope, and the Claude apps gateway preserves those messages, `prompt is too long` being one. A provider-shaped error is replaced. An unclassifiable one becomes `upstream rejected the request` (`400`) or `request too large for this upstream` (`413`). One that the gateway does classify arrives as a `capability_rejected:` token.